**Q: My Claude setup authenticates with AWS credentials. Do I have to pass my keys in directly, or is there another way?**

Passing them directly is only one of two main options. A reference answer in the Claude Cookbook's guide on retrieval augmented generation (July 2024) lists both:

- **Direct credentials.** You provide the AWS access key and secret key yourself. A session token is optional.
- **Default AWS credential providers.** You rely on credentials picked up from the `~/.aws/credentials` file or from environment variables.

If your credentials already live in `~/.aws/credentials` or in environment variables, the second option lets you use them there without supplying the keys directly.